**Routing `bridge.claudeusercontent.com` through a corporate proxy**

`bridge.claudeusercontent.com`, the bridge between Claude Code and the Claude in Chrome extension, should leave the network through the same proxy egress as `claude.ai` and `api.anthropic.com` when an organization has IP allowlisting enabled for Claude. Placing it in the same Zscaler app segment or Netskope steering policy is one way to do so. The fallback is adding the proxy's egress address for this host to the organization's IP allowlist. Use the fallback only with an address dedicated to the organization, since a shared egress range also admits the proxy vendor's other customers.